`/claude-for-msft-365-install:consent` is a command of the claude-for-msft-365-install plugin, published in the GitHub repository anthropics/financial-services. It provides Azure admin consent URLs for the Claude Office add-in. Each URL gives a one-time approval for a tenant. One covers Entra SSO (single sign-on), and the other covers Outlook's access to Microsoft Graph, through which Claude for Outlook reads mail and calendar. The command is run inside a session:

```
/claude-for-msft-365-install:consent
```